The "Chat and Cowork unified" setting, which enables Unified Claude on Claude Team plans, turns on by default on December 1, 2026. An admin can prevent this by selecting "Keep disabled" before that date. The setting lives in Organization settings > Capabilities, and Unified Claude is the experience that combines chat and Claude Cowork in one conversation for an organization's members.